**Q: Something differs between consecutive Claude API requests and kills my prompt cache. Do I need to log full payloads to find it?**

Not on platforms that have cache diagnostics, which is the first tool to reach for. Include a `diagnostics` object on every request. On the first request, set `previous_message_id` to null:

```json
{ "diagnostics": { "previous_message_id": null } }
```

On each later request, set `previous_message_id` to the previous response's `id`. The response's own `diagnostics` object then names where the two requests diverged, with no payload logging needed. The current shape is documented at `https://platform.claude.com/docs/en/build-with-claude/cache-diagnostics.md`.

Availability depends on the platform. Where cache diagnostics is missing, fall back to diffing the request payloads.